**I assumed going adaptive meant changing one word, `"enabled"` to `"adaptive"`, and leaving my token budget in place. What else is involved?**

There are three edits to the Messages API request. Delete `budget_tokens`, change `thinking.type` to `"adaptive"`, and add `output_config.effort`, which takes over from the budget as the control for thinking depth. Effort sits in its own `output_config` argument beside `thinking`.

A Python call to Claude Sonnet 4.6 that had `thinking={"type": "enabled", "budget_tokens": 10000}` ends up like this:

```python
response = client.messages.create(
    model="claude-sonnet-4-6",
    max_tokens=16000,
    thinking={"type": "adaptive"},
    output_config={"effort": "high"},
    messages=[{"role": "user", "content": prompt}],
)
```

Treat `"high"` as an example, not as the equivalent of 10000 tokens. Begin with the level recommended for your model and test alternatives on your own evaluations.